Someone browsing Model Context Protocol (MCP) community resources may come across the GitHub repository modelcontextprotocol/agents-wg or the Discord channel `#agents-wg`. The first is a group repository and the second is that group's channel on Discord. Both belong to the MCP Agents Interest Group, whose mission is making interactions with agent-backed systems interoperable over MCP.